Autonomous development running 24/7 through enhanced CI/CD integration was one of several items in progress when Anthropic published its case study on an AI coding agent provider. Others were multi-agent pipelines to handle complex workflows and remote agents with security-first deployment, and further work on testing and quality assurance was planned. These items made up the roadmap of Zencoder, a Claude Code SDK user, whose focus was on more autonomous capabilities and more enterprise features.